Before writing signature-checking code from scratch for the events an MCP server will POST to her app, Mei asks whether the Standard Webhooks verifier she already uses for other services would do.

It will, unmodified. Webhook delivery in the MCP Events extension (SEP-3415, created 2026-10-05, status Final) is a profile of Standard Webhooks. Every delivery MUST include four headers:

- `webhook-id`, which identifies the delivered message
- `webhook-timestamp`, the request's Unix timestamp in seconds
- `webhook-signature`, the signature to verify
- `X-MCP-Subscription-Id`, the subscription `id`

Only the last is specific to MCP. It exists so that a receiver can select the right secret without parsing the body. Mei reads `X-MCP-Subscription-Id`, looks up that subscription's secret, and hands the secret and raw request to her off-the-shelf verifier.